**Sometimes it's ignored, sometimes it's wrong**

Ivan, an event planner, wrote custom instructions for Claude, called a skill, to format conference schedules. Some days they seem unused, and other days the schedules come out differently from one run to the next.

Anthropic's November 19, 2025 article "How to create Skills: Key steps, limitations, and examples" advises testing triggering and execution separately. Triggering is whether Claude calls the skill at all, and execution is how the instructions are carried out. Each has its own fix.

If the skill doesn't activate, broaden its description and add use cases. If results are inconsistent, make the instructions more specific and include validation steps. The article also recommends creating a test case library that covers normal usage, edge cases and out-of-scope requests.